Hana automates data entry into a supplier's web form. She wants her agent to understand how the form is structured and then point at a particular field without working out pixel positions.

The `read_page` tool in the Claude Messages API's browser toolset does this; its input type is `BrowserReadPageInput`. It returns a structured accessibility tree of the page, or of the subtree rooted at `ref` when that input is given. The tree contains element references such as [ref_7], and those references can serve as targets on later actions. A reference target looks like this:

```json
{"type": "ref", "ref": "ref_7"}
```

Hana has to keep two limits in mind. A reference is scoped to the tab that produced it, and it becomes stale after navigation or a major re-render of the page.